**Router sends traffic to Claude Opus 5, Claude Haiku 5.5 and Claude Sonnet 5.5. One shared config for skipping thinking?**

You need two values. On the Messages API, Claude Opus 5 and Claude Haiku 5.5 turn off thinking with `disabled`, and Claude Sonnet 5.5 does it with `between_tools`:

```python
THINKING_OFF = {
    "claude-opus-5": {"type": "disabled"},
    "claude-haiku-5-5": {"type": "disabled"},
    "claude-sonnet-5-5": {"type": "between_tools"},
}
```

Pass the matching entry as the `thinking` parameter. The effort condition is the same for all three: thinking can be off only at `high` effort or lower. Behavior differs a little. With `disabled`, Claude doesn't think at any point in the turn. With `between_tools`, Claude Sonnet 5.5 skips up-front thinking, but progress updates still arrive as thinking blocks.